A `<Warning>` block is what SEP-2577, the Model Context Protocol (MCP) proposal created 2026-04-14 and now Final, places after the title at the top of three draft specification pages: client Roots, client Sampling and server utilities Logging. The Roots version reads as follows, with the release date left as a placeholder, and the other two differ only in the feature name:

```mdx
<Warning>
**Deprecated**: The Roots feature is deprecated as of this specification
version. It will remain fully functional in all specification versions released
within one year of the <YYYY-MM-DD> release. Each of those versions will
continue to support it for one year after its own release.
</Warning>
```